Kwame writes internal tools for an engineering team that spends hours digging through vendor manuals online. He has added Anthropic's new search tools and is looking for a switch to enable result filtering.

He does not need one. Anthropic said on February 17, 2026 that dynamic filtering is turned on by default when the new web search and web fetch tools are used with Claude Sonnet 4.6 and Claude Opus 4.6 on the Claude API. Dynamic filtering is the step in which Claude writes and runs code to trim results before they enter context. For complex web search queries, such as sifting through technical documentation or verifying citations, Anthropic said users can expect performance improvements similar to those on its benchmarks, an average of 11% across BrowseComp and DeepsearchQA. Kwame's manual-digging task resembles the first of those examples.